**My HTTP wrapper treats anything other than 200 as a failure, and it's logging an error whenever I remove a Claude Managed Agents environment. Status is 204. Did the removal fail?**

It succeeded. 204 is the status that deleting an environment returns, so your wrapper should accept it for this call:

```
DELETE /v1/environments/{id}
```

Here `{id}` is the ID of the environment, the reusable container template that sessions point to with `environment_id`. Be aware that delete is a separate operation from archive. Archiving uses `POST /v1/environments/{id}/archive` and leaves the environment read-only, with existing sessions continuing and new sessions unable to reference it. If your wrapper is calling `DELETE` and seeing 204, that is the expected response.